**Q: I'm new to this and want to check two assumptions about documents that Claude's Skills produce. I think Anthropic doesn't keep them forever, and I think I don't need a second key to fetch them. Am I on track?**

Yes on both counts. The Claude Skills Cookbook notes that files are stored temporarily on Anthropic's servers, and it says downloaded files should be saved to your local `outputs/` directory, the folder that its project layout sets aside for generated files.

As for credentials, the cookbook says the Files API, which is the API you use to download those files, uses the same API key as the Messages API. In its Excel example, one `Anthropic` client both creates the spreadsheet and downloads it.